Counsel for a software distributor learns that the other company is sending someone to testify on the company's behalf rather than as an individual, and she is unsure how far that person's answers commit the business. The deposition-prep skill in Anthropic's claude-for-legal litigation-legal plugin handles this as its own posture: the corporate representative, under 30(b)(6) or a state equivalent. It notes that topic designation, the rules on binding the entity, and the distinction between personal knowledge and corporate knowledge all have distinct rules. Claude is told to research the applicable deposition rule for the forum along with the 30(b)(6) or state-equivalent procedure. It must also confirm three points: what topics were designated, who was produced, and the scope of binding testimony.